**Cleaning `cited_text` before display**

`cited_text` is the field of a Claude API citation that holds the passage quoted from the document. The Claude Cookbook's Python visualizer normalizes its whitespace in two steps before showing it. First, every `\n` and `\r` becomes a space. Second, `" ".join(cited_text.split())` collapses any runs of spaces that the replacement may have created. The result is a single-line string suited to a reference list.

```python
cited_text = citation.cited_text.replace("\n", " ").replace("\r", " ")
# Remove any multiple spaces that might have been created
cited_text = " ".join(cited_text.split())
```